# Worked example: a waiting-room transfer with missing video

Consider an app built on the Zoom Video SDK for web with a custom waiting room: a customer joins a waiting session and is then transferred to a main session with an advisor. After the transfer, the customer cannot see the advisor, and the customer's own video shows up far down the page. The Zoom plugin for Claude (anthropics/knowledge-work-plugins) covers both symptoms in its troubleshooting guide.

**The missing advisor.** The guide lists three likely causes: the advisor is not publishing video (`bVideoOn` is false), an event listener race occurred during the waiting-to-main rejoin, or the attach ran too early during stream readiness. A participant table tests the first:

```javascript
const users = client.getAllUser();
console.table(users.map(u => ({
  userId: u.userId,
  name: u.displayName,
  videoOn: u.bVideoOn,
  muted: u.muted,
  audio: u.audio
})));
```

Stream methods `getActiveCamera()`, `getActiveMicrophone()`, `isCapturingVideo()`, `isAudioMuted()`, `isSupportHDVideo()` and `getVideoMaxQuality()` add the stream's own state. Suppose the advisor's `videoOn` is true, leaving the two timing causes. The fix pattern binds listeners once and gates their logic by the current session mode. On main join it runs an immediate `getAllUser()` render pass plus a short retry/poll window for late streams, and it handles `peer-video-state-change`, `user-added` and `user-updated`.

**The misplaced self view.** Here the cause is a CSS/DOM mismatch between the container and the elements the SDK inserts. Mounting video in `video-player-container` and sizing its children explicitly corrects it:

```css
video-player-container video-player,
video-player-container canvas,
video-player-container video {
  width: 100%;
  height: 100%;
  display: block;
}
```